**Troubleshooting entry: unsure whether EFS is working for staff use of Claude**

*Applies to:* companies that serve Claude to their own customers and have added Enterprise Frontier Safeguards (EFS, in beta) to an internal organization on Claude Platform. An internal organization is the separate one that carries employees' use of Claude rather than customer traffic.

*Symptom:* EFS has been set up in a new workspace of the internal organization, and you can't tell whether it is correct.

*Action:* Run the steps titled "Check your setup", which are part of the EFS setup guide. Those steps are how you verify EFS for an internal organization.

*Symptom:* A change is refused, a control that you expected is missing, or you receive an error code.

*Action:* Go to the EFS "Troubleshooting" guide written for companies that serve Claude to customers. Its scope is refused changes, missing controls, and error codes. Check your role too: after organizations are linked, only someone who is an admin of all of them can make changes in the Verification Portal.

*Symptom:* The question is about the terms, the bucket, or the workspaces.

*Action:* Read "Set up your organization", the EFS guide for companies that serve Claude to customers. Terms, bucket, and workspaces make up the organization setup, which is a one-time job.

*Symptom:* The internal organization can't send requests.

*Action:* An internal organization created in the Verification Portal needs its own credits or a contract first.

*Symptom:* The internal organization has no access to EFS.

*Action:* Find your case under "Accept the terms". On Claude Platform, accepting the terms grants EFS only to organizations that don't process protected health information (PHI). An organization with HIPAA readiness on can't get EFS, and that setting can't be turned off.